**I searched the Java and C# Anthropic SDKs for a `middleware` list like Python's and found nothing. Can those clients hold two middleware?**

They can, under different names: Java adds interceptors and C# sets handlers. In every Anthropic SDK language, you pass all the middleware when you create the client:

- Python: `middleware=[first, second]`
- TypeScript and Ruby: `middleware: [first, second]`
- C#: `Handlers = [first, second]`
- Go: `option.WithMiddleware(first, second)`
- Java: `.addInterceptor(first).addInterceptor(second)`
- PHP: `'middleware' => [$first, $second]`
- Rust: `.middleware(first).middleware(second)`

Registration order matters. The first middleware wraps the second, so its "before" code runs first and its "after" code runs last.